**Keeping variable names through a long refactor**

Halfway through a large refactor, a mobile developer notices that his coding agent, built on the Claude API, lost track of exact variable names after its older history was condensed. He had been pasting reminders into the chat by hand.

The condensing step is compaction (the `compact_20260112` edit), which replaces earlier turns with a summary and tends to drop fine specifics. Its `instructions` parameter lets him name the details at risk of being lost. An example for a coding context is:

> Focus on preserving code snippets, variable names, and technical decisions.

The same approach works in other domains. A research agent's instructions might ask to preserve every lifespan figure and effect size with its source organism. Custom `instructions` completely replace the default summarization prompt, so he is responsible for the full framing of the summary.